**`match.audience` for v2.0 Entra tokens**

`match.audience` is the field of an Anthropic federation rule that is compared with the `aud` claim of an incoming token. When the tokens are Microsoft Entra v2.0 tokens, its value is a GUID: the client ID, written `<APP_ID>`, of the app registration created in the tenant to represent the Claude API audience. Decode a real token from the workload and copy its `aud` value exactly.

```json
"match": {
  "audience": "<APP_ID>",
  "claims": { "oid": "<object ID>", "tid": "<TENANT_ID>" }
}
```